**Q: Since setup generated the CA for our Claude Enterprise MCP tunnel, I figured it all refreshes itself. True?**

Only partly. With the setup token certificate option, the server certificate renews through a daily renewal, but the certificate authority (CA) that setup created is yours to replace. Track the two separately:

| Credential | Where the expiry date is | What to do before then |
| --- | --- | --- |
| CA | The tunnel's page in claude.ai | Replace the CA that setup created |
| Server certificate | Your install | Check that renewal runs |

Renewal doesn't check the CA's expiry date, so a working renewal tells you nothing about the CA. The connect token also expires, and its date is on the tunnel's page.